**Why does one trimmed tool result show up as a failure over and over in my Claude API logs?**

Because a stale block keeps failing. On models with preserved thinking (Claude Fable 5.2, Sonnet 5.5+ and others), editing an earlier turn invalidates the `thinking` blocks after it, and with `drop_block` the response lists the drop in `input_transformations`. A block that fails once fails again on every later request that replays it. In a ten-turn conversation with a single edit at turn 3, eight responses carry entries, yet there is one break. Count new dropped blocks per conversation, not entries per request. Tallying entries overstates the damage, while the per-conversation count tells you whether a fix worked.